**Creating and iterating `tool_runner` in the Claude Cookbook zoom tool**

`client.beta.messages.tool_runner` (Anthropic Python SDK, beta namespace) is created in the Claude Cookbook zoom-tool notebook with `max_tokens=8192`, `tools=[zoom]` and `max_iterations=20`. The returned runner is iterable, and `for message in runner:` yields messages whose content blocks can be inspected. Tool calls are the blocks with `type == "tool_use"`, each carrying a `name` and an `input`.

```python
runner = client.beta.messages.tool_runner(
    model=model,
    max_tokens=8192,
    tools=[zoom],
    messages=messages,
    max_iterations=20,
)
for message in runner:
    called = [block for block in message.content if block.type == "tool_use"]
```

`zoom` is the notebook's `@beta_tool` function that crops and magnifies an image region.